A physics teacher on a new Windows laptop starts a long proof run, and the shell replies that Python "was not found" and can be installed from the Store. What does he need, and what happens next?

The `/math-proof:siege` skill of the math-proof plugin for Claude Code needs Python 3.7 or later on the PATH, as python3 or python, to run its bookkeeping script ledger.py. When the shell says python3 cannot be found, or returns another failure in place of the script's "usage:" line, as with this Store reply, the skill has Claude use `python` from then on and try once more. If that fails too, Claude tells him the bookkeeping script could not be run, quotes the command and the shell's reply, states the Python requirement, says the same line will work once that is fixed, and stops.